# Decision guide: keeping Claude Tag quiet, out, or confined in Slack

Pairing Claude Tag, Claude's presence in Slack for Team and Enterprise plans, covers the entire workspace. The control that narrows it depends on your goal.

**You want it silent unless tagged.** Set `How Claude participates` to `Only when @-mentioned`. This is a per-channel setting with no organization-wide version, and it applies to everyone in the channel. Three routes change it: the channel's General tab in Organization settings, the channel's Configure page, or telling Claude Tag in the channel. When `Channel member edits` is set to `Block`, members lose the second and third routes, although a channel manager can still use the Configure page.

**You want it out of one channel.** Use that channel's `Enable Claude Tag in this channel` switch, which keeps it out even if someone invites it.

**You want it out of a group of channels.** Add a Blocked channel pattern in the Advanced settings. Matching channels stay closed to Claude Tag despite any invitation, so the block can be in place before anyone tries.

**You want it only in chosen channels, such as a pilot.** After launch, follow the steps for limiting Claude Tag to specific channels, using the Slack page's `Enable Claude Tag in Slack` switch wherever they say "Respond in all channels." Read the text under the switch first. "Off: Claude stops responding in channels" means the switch can't confine Claude Tag, and blocked channel patterns have to do the job. On a Team plan, those patterns are the fence.

**You want something that isn't offered.** Unavailable controls include third-party deployment, renaming the app, per-user spend caps, and session-length enforcement.